**Answering MCP input requests without a dialog**

By default, a Claude Code user sees a dialog in the terminal whenever a connected MCP server asks for information mid-task, with no configuration needed for it to appear. These requests are known as elicitation. A user who would rather have them answered automatically, with no dialog on screen, can set that up with a Claude Code hook, the one named `Elicitation`.